To identify risky changes, the Claude Code team relied on a classifier that worked from the team's description of the product and risks. Other teams can use Claude Approvals for the same purpose; it was in beta as of December 17, 2026. Design choices played a part too: the team started reducing the startup path of the Claude Code CLI so that risk would be isolated in smaller components. Anthropic's "The path to an AI-native SDLC" attributes this account to "Our PRs doubled every 45 days. Here's how code review kept up".